For months, a hotel chain's script for drafting replies to guest reviews has called the Claude API with cURL and three headers. Then an administrator hands the developer a replacement key, remarking that this one covers the entire company account. She wonders whether swapping the environment variable is the only change needed.

One header has to be added. A key scoped to the whole organization requires `anthropic-workspace-id` on its requests, set to a workspace ID of the form `wrkspc_...`:

```bash
curl https://api.anthropic.com/v1/messages \
  -H "Content-Type: application/json" \
  -H "x-api-key: $ANTHROPIC_API_KEY" \
  -H "anthropic-version: 2026-10-21" \
  -H "anthropic-workspace-id: wrkspc_..." \
  -d '{"model":"claude-opus-5-6","max_tokens":16000,"messages":[{"role":"user","content":"Reply to a guest who praised breakfast but found the lift slow."}]}'
```

She replaces `wrkspc_...` with the real ID. There is one exception: Admin API requests refuse this header, so any such request she writes later omits it.